A library-catalog software vendor opened two new AWS accounts this quarter. One takes over Claude work from an older account where the company's approved Anthropic programs already apply. The other is a playground for a staff hack week. An engineer wonders whether both need paperwork, or neither.

Only the first should become a linked cloud account, meaning an account that the organization has proved it administers through Anthropic's Verification Portal. Starting to use Claude in another AWS account, Google Cloud project, or Azure subscription that needs the same programs calls for linking that one as well.

The playground should be left alone. Programs that the organization is already approved for can apply as soon as an account is linked, so linking belongs only to accounts that ought to have them. A careless link is also hard to take back, because only Anthropic can unlink an account.